**BiggerPockets in Claude: An Overview**

BiggerPockets is a plugin listed in the Claude marketplace that brings real estate investment analysis into Claude. It supports two kinds of work: underwriting real estate deals, meaning running the numbers on a prospective investment, and searching BiggerPockets' investing library.

For underwriting, the plugin runs the same deal calculators that investors use on BiggerPockets.com. There are seven of them: buy-and-hold rental, BRRRR, fix-and-flip, wholesale, rehab estimate, mortgage payment, and the 70% rule. Access is conditional, because the calculators require BiggerPockets Pro or an active free Pro trial.

What comes back from the calculators is a set of headline numbers for the deal. These are monthly cash flow, cap rate (capitalization rate), cash-on-cash ROI (return on investment), NOI (net operating income), maximum allowable offer, and total cash needed.

The second kind of work is research. A user can search the BiggerPockets library, which consists of forum discussions and blog articles, by asking in natural language. Content search is open to all BiggerPockets members, so a member who has neither Pro nor an active Pro trial can still look through the forums and the blog from Claude even though the deal calculators are unavailable to that member.